Developers who want to build and test integrations with Intuit APIs can get help with the setup from inside an AI-enabled development environment. The Claude marketplace on claude.com carries a plugin described as serving this purpose, with an "Add to Claude" option on its page. That plugin, which assists in setting up an Intuit API integration, is named Intuit Developer.